**I keep hitting Ctrl+S by accident in Claude Code's prompt. Can I just turn that shortcut off without assigning something else?**

Set its action to `null`. Run `/keybindings` to open `~/.claude/keybindings.json`, then add a block for the context where the shortcut applies. The main chat input is the `Chat` context:

```json
{
  "bindings": [
    {
      "context": "Chat",
      "bindings": {
        "ctrl+s": null
      }
    }
  ]
}
```

Claude Code detects the change and applies it without a restart. The same `null` value unbinds chords, the multi-keystroke sequences written with spaces, so `"ctrl+x ctrl+k": null` in the `Chat` block removes that default chord. Reserved shortcuts such as Ctrl+C and Ctrl+D are hardcoded and cannot be rebound.